# Troubleshooting a New Local MCP Server

This entry covers common points of confusion when writing a new Model Context Protocol (MCP) server for protocol version `2026-07-28` that runs on the same machine as its AI application.

**"I am unsure which transport a local server needs."**
MCP has two transports, stdio and Streamable HTTP. Stdio is the one built for local processes on one machine: it talks directly over standard input/output streams, so there is no network overhead and performance is optimal. Streamable HTTP is what enables communication with remote servers.

**"My design sends diagnostics through MCP's protocol logging."**
Protocol logging, a server feature, is deprecated as of `2026-07-28`. A new stdio server should write its logs to `stderr`, or use OpenTelemetry.

**"My design relies on roots to learn which folder to use."**
Roots, a client feature, is deprecated as of the same version. A new implementation should receive directories or files another way. They can arrive as parameters of a tool (an executable function that the server exposes), as URIs of resources (data sources that the server exposes), or as part of the server's configuration. A file search tool, for instance, can accept the directory as one of its parameters.

**"I worry that moving to a remote server later means redesigning my messages."**
The message format stays the same. MCP's transport layer takes care of communication channels and authentication, including connection establishment, message framing and secure communication, and it abstracts those details away from the protocol layer. Both stdio and Streamable HTTP carry identical JSON-RPC 2.0 message formats, so the change is confined to how messages are carried and authenticated.